**Q: I walked away after Claude Code's agent view warned that my background sessions "will stop in about a minute." I got back ten minutes later, so I assume those conversations are gone for good and I have to start over?**

The conversations aren't gone. That notice means no supervisor, the background service that runs Claude Code's background sessions, was running when agent view exited. Once about a minute passes without a new supervisor, the sessions do stop, but each one's saved conversation stays on disk.

To bring a session back, attach to it or send it a reply, and it restarts from its saved conversation. Open agent view (in research preview) with `claude agents` to find the row, or run `claude attach <id>` with the session's short ID. Next time, running `claude agents` within the minute keeps the sessions from stopping at all.